Two checks separate the proxy-authorization failures on a runner in a Claude Code self-hosted environment, available in public beta on Team and Enterprise plans. A runner that couldn't open its loopback listener exits during startup with the message `could not start the proxy-authorization listener`. A runner that starts, but whose sessions can't get through the authenticating egress proxy, calls for a manual test: execute the command on the host and see whether the entire header value appears on stdout. The command to test is the one passed to `--proxy-authorization-command`.